Roughly 24 credits per edit at the default 2K, or roughly 48 at 4K when product detail matters, buys an angle-shifted reference image from nano-banana-2 for each of segments 2..N. QuickDesign's UGC video pipeline spends this on podcast, editorial, cinematic and multi-shot videos, and on requests for "different angles". A reference image with an editorial pose, prop interaction or dramatic lighting likely calls for it too, according to the QuickDesign skill, even unasked; the plan summary then shows the choice so the user can change it. The style is named angle-cut.